A Python developer who already has a system prompt and a user message ready for the Claude API can measure them with no reshaping. The prompt stays in the `system` argument and the conversation stays in `messages`. Below, `response.json()` shows `{ "input_tokens": 14 }`, an estimate for `claude-opus-5-6`. The method in Anthropic's Python SDK that produces it is `count_tokens` on `client.messages`.

```python
client = anthropic.Anthropic()

response = client.messages.count_tokens(
    model="claude-opus-5-6",
    system="You are a scientist",
    messages=[{"role": "user", "content": "Hello, Claude"}],
)

print(response.json())
```